**Glossary of steering terms for Claude Managed Agents**

**Consolidation.** The routine a client runs whenever it connects to a session's events, on first contact as well as after a drop. In Python it calls `client.beta.sessions.events.stream(session_id=...)`, then `client.beta.sessions.events.list(session_id=...)`, in that order so the two overlap. History events are emitted first, stream events follow, and repeats are removed by `event.id`.

**Message queuing.** The server holds user events and processes them in order. In this TypeScript sketch, `openStream` and `sendMessage` are application helpers:

```ts
const stream = await openStream(sessionId);
await sendMessage(sessionId, "Summarize the README");
await sendMessage(sessionId, "Actually also check the CONTRIBUTING guide");
await sendMessage(sessionId, "And compare the two");
```

All three messages enter one session, and the stream carries a single coherent turn that answers them together.

**Settle events.** `user.tool_confirmation`, `user.tool_result`, `user.custom_tool_result` and `user.interrupt`. Ordinarily `client.beta.sessions.events.send()` enqueues an event at any moment, with no status to wait for. Only settle events pass when a call is waiting on the client (`stop_reason: requires_action`) or the session is paused at its budget (`budget_reached`); a `user.message` then draws a 400. Sessions with async tools usually accept a `user.message` while waiting on the client.

**No-op interrupt.** The normal result of sending `user.interrupt` to a session that is already `idle`: nothing happens.

**Re-queued work item.** The exception to that rule, found on self-hosted environments. If a worker fails the work item it claimed, for instance because a memory store would not mount, the session rests at `idle` with `stop_reason: requires_action` and emits no error event. A `user.interrupt` makes the work available again for the next worker claim.